Stepping back to an earlier version does not remove thinking in two Claude model families. Adaptive thinking, in which the model determines when and how much to think, is permanently on across their 5, 5.1, and 5.2 releases on the Claude API, with no way to disable it. The first family is Claude Fable: Claude Fable 5 (`claude-fable-5`), 5.1 (`claude-fable-5-1`), and 5.2 (`claude-fable-5-2`). The second is Claude Mythos: Claude Mythos 5 (`claude-mythos-5`), 5.1 (`claude-mythos-5-1`), and 5.2 (`claude-mythos-5-2`).